# Questions and answers on Zoom REST API authentication

The answers below come from the authentication-flows guide in the rest-api skill of the partner-built Zoom plugin, which is kept in Anthropic's knowledge-work-plugins GitHub repository.

**Can any Zoom REST API request skip authentication?**
No. The guide states: "All Zoom REST API requests require OAuth 2.0 authentication."

**Which OAuth flows are supported, and for what?**
There are four, each a different way for an app to obtain an access token.

| Flow | Intended for | Token lifetime |
|---|---|---|
| Server-to-Server OAuth | Backend automation, bots, integrations | 1 hour |
| Authorization Code | User-facing web apps | 1 hour (refresh: 15 years) |
| Authorization Code + PKCE | SPAs (single-page apps), mobile apps | 1 hour (refresh: 15 years) |
| Device Code | TV/IoT devices, CLI tools | 1 hour (refresh: 15 years) |

**Does one flow give a longer-lived access token than the others?**
It does not. The guide gives 1 hour for all four. The 15-year figure is a refresh lifetime, listed for Authorization Code, Authorization Code + PKCE and Device Code. No refresh lifetime is listed for Server-to-Server OAuth.

**Is JWT a fifth option?**
JWT appears in the guide only as a legacy method marked deprecated, with the direction to migrate to Server-to-Server (S2S) OAuth.

**Where is the fuller implementation material?**
For complete code examples, token storage and production patterns, the guide refers readers to the zoom-oauth skill.